For the sake of tidiness, a developer building a vinyl record shop's stock-checking agent in Go wants three neighbouring settings written the same way, each with an ampersand in front. They control how stale inventory lookups are dropped from the conversation with Claude.

The fields of `BetaClearToolUses20250919EditParam`, the Anthropic Go SDK's edit for clearing old tool results, do not share a shape. `Keep` (`BetaToolUsesKeepParam`) and `ClearAtLeast` (`BetaInputTokensClearAtLeastParam`) are plain structs, assigned directly. `Trigger` is a union, a wrapper in which one variant is set, and its `OfInputTokens` variant takes a pointer to `BetaInputTokensTriggerParam`. All three inner structs hold their number in `Value`:

```go
&anthropic.BetaClearToolUses20250919EditParam{
    Trigger: anthropic.BetaClearToolUses20250919EditTriggerUnionParam{
        OfInputTokens: &anthropic.BetaInputTokensTriggerParam{Value: 30000},
    },
    Keep:         anthropic.BetaToolUsesKeepParam{Value: 3},
    ClearAtLeast: anthropic.BetaInputTokensClearAtLeastParam{Value: 5000},
}
```

These numbers are examples. The edit is a Claude API beta and needs `context-management-2025-06-27` in `Betas`.